# A conversation about a public feedback bot

Two engineers were preparing a feedback bot on self-hosted Claude Managed Agents. Their server called the Claude API directly, and anyone could submit a message with an image link, which the client forwarded as a `url` source.

**Dana:** Web tools are off on our server and MCP is locked down, so those links can't reach arbitrary sites, right?

**Ravi:** They can. The server's web and MCP settings don't govern images and documents sent by URL. The Claude API is able to load them from any site, whether web tools are on or off.

**Dana:** Why is loading a picture a risk?

**Ravi:** A URL can carry data to whichever site it names. Our submitters are untrusted, so we check each URL before the message goes to a session.

**Dana:** Is there a switch that blocks them outright?

**Ravi:** An organization admin can turn off images and PDFs by URL in the Claude Console. It has to be done in the organization that owns our server's Developer API key, and it affects every application in that organization, so we'd tell the other teams first.

**Dana:** What else needs a decision before launch?

**Ravi:** Dynamic workflows. That beta feature runs agents' scripts inside our server, and it is enabled by default. We have to choose whether it stays on.

**Dana:** And how does our ticketing MCP server know that this bot is the caller?

**Ravi:** Agent tokens, an optional feature that the hosted service doesn't have. The server attaches a short-lived, signed token to the agent's MCP calls, and the receiver verifies which agent sent them.